The `path` argument of a `write_file` tool call on the Claude API is text that the model generated, so an application has to treat it as untrusted output. The tool's `input_schema` can require `path` to be a string, but passing that check says nothing about where the string points. A value containing `..`, an absolute path, or a path that goes through a symlink can each land outside the project root. Code that runs the tool must reject such paths before it writes anything.